The Connectors Directory, Claude's list of available connectors to apps and services, can be opened from inside a chat. Click the "+" button in the lower left corner of the chat, or type "/" to open the same menu. Hover over "Connectors," select "Manage connectors," and click the "+" button next to Connectors. A Connectors modal opens, showing the available connectors by category or as a complete list to scroll through.